**Limits of a loop that remembers only in memory**

A restarted process forgets whatever it held in ordinary Python sets and dictionaries. For a Claude Managed Agents client using async tools (calls overlap with the agent's work), that includes the events it handled, the calls that have results, and the approvals it gave. A loop built this way suits a narrow case: a single turn in progress, on a session created by that very process. Surviving a restart calls for storage that outlives the client, in place of variables such as `seen`, `closed` and `approved`.